**Which fields does the runner from `/claude-api build-eval` log no matter what I choose?**

It logs `model` and `usage` on every case. When `/claude-api build-eval` sets up an eval for your Claude app, it offers a menu of side-channel metrics, which are per-case measurements other than output quality, such as latency, output length and cost. Your picks decide which columns are displayed, and `model` and `usage` are recorded whichever ones you select.

The practical effect is that leaving cost off at the start is reversible. If you chose only latency and tool-call count, and later decide that spend matters, a `cost_usd` column can be added at that point, because the model and usage for each case were already being recorded.